An independent malware analyst chats with Claude in the browser, codes with it in the terminal, and runs a small script overnight that uses a saved key. She has heard the saved key will stop being acceptable and wants to know how each of these uses should log in.

For an individual's Defense Access grant in Anthropic's Cyber Verification Program, static or long-lived credentials, including API keys, must not be used to access the model by December 15, 2026. Her hands-on use has a ready path: Claude Code, Claude Console, and claude.ai authenticate through OAuth. The overnight script is a workload, and programmatic access for workloads, where offered, must use Workload Identity Federation. Until that date, one API key remains permitted under strict conditions, including replacement at least every 7 days.